A `Run` helper for custom tools in a C# Claude Managed Agents (beta) client ends every execution by sending a `BetaManagedAgentsUserCustomToolResultEventParams`. When the tool succeeds, its output goes in a text block with `IsError` false, and null or empty output is replaced by "(no output)". When it throws, the block holds a failure message that the agent reads, with `IsError` true. `RunCustomTool` is your tool code, and `Send` is your helper that posts one event to the session.

```csharp
Task Run(BetaManagedAgentsAgentCustomToolUseEvent call)
{
    string text;
    bool failed = false;
    try { text = RunCustomTool(call.Name, call.Input); }
    catch (Exception ex) { (text, failed) = ($"{call.Name} failed: {ex.Message}", true); }
    return Send(new BetaManagedAgentsUserCustomToolResultEventParams
    {
        CustomToolUseID = call.ID,
        Content = [new BetaManagedAgentsTextBlock { Text = string.IsNullOrEmpty(text) ? "(no output)" : text }],
        IsError = failed,
    });
}
```